A marketing analyst has finished creating his app in the Asana developer console, has its two credentials copied, and now needs the exact line that links Claude Code to Asana. The Asana plugin's `/asana-setup` command gives it. He runs this in his own terminal, replacing `YOUR_CLIENT_ID` with the Client ID of his OAuth app:

```bash
claude mcp add --transport http \
  --client-id YOUR_CLIENT_ID --client-secret \
  --callback-port 8080 \
  asana https://mcp.asana.com/v2/mcp
```

The command adds Asana's V2 MCP server, at `https://mcp.asana.com/v2/mcp`, under the name `asana` with the `http` transport. The `--client-secret` flag has no value because it opens a hidden prompt for the Client Secret, which is why a real terminal is needed. The `--callback-port 8080` setting matches the Redirect URL `http://localhost:8080/callback` that he registered with the app.